The `group_by[]` parameter accepts at most five dimensions per request to Claude Platform's Usage and Cost Analytics API (beta). Available dimensions include `model`, `workspace_id`, `api_key_id`, `service_tier`, `product` and `actor`. Whatever you leave out of the grouping is returned as `null`. Because the name contains `[]`, curl needs `--globoff`:

```bash
curl --globoff \
  -H "anthropic-beta: analytics-usage-cost-2026-08-24" \
  -H "x-api-key: $ANTHROPIC_API_KEY" \
  "https://api.anthropic.com/v1/organizations/analytics/usage?starting_at=$START&group_by[]=model&group_by[]=workspace_id"
```

Rows from this request have `api_key_id` set to `null`.